**Lab exercise: break a collector's reverse proxy and predict the Claude API's error**

An OpenTelemetry Collector's OTLP/HTTP receiver listens on port 4318 by default, while the Claude API delivers spans to HTTPS on port 443. One solution is a reverse proxy in front of the collector. In this exercise, register the proxy's URL as a test destination (the Console entry that tells the API where to send spans), introduce one fault at a time, and predict the delivery error.

| Fault you introduce | Error to expect |
| --- | --- |
| Change the authentication header to a wrong value | HTTP error (status 401) or HTTP error (status 403) |
| Mistype the path in the **OTLP endpoint URL** or **Traces endpoint URL** | HTTP error (status 404) |
| Make the proxy redirect to another URL | Redirect (status 3xx) |
| Point the hostname at a non-public IP address | Invalid address |
| Make the hostname's DNS server return errors | Temporary DNS failure |
| Install a faulty certificate | TLS failure |
| Make the port unreachable | Connection failure |
| Delay responses past the delivery timeouts | Timeout |
| Overload the proxy, rate-limit requests, or cause a server error | HTTP error (status 408, 429, or 5xx) |
| Refuse requests because of their size or format | HTTP error (another 4xx status) |

In production you read the table from right to left, and the left column becomes a likely cause. "Invalid address" has a second one: a hostname that doesn't exist. "Another 4xx status" means any 4xx other than 401, 403, 404, 408, or 429.

Run the redirect case last. The API doesn't follow redirects, and a `3xx` response makes it disable the destination. Enter the URL that the endpoint redirects to, then enable the destination again.